While working through response-handling code for the `anthropic` Python SDK upgrade from 0.x to 1.x, one group of call sites can be skipped. The edits exist because `.with_raw_response` switches from `LegacyAPIResponse` to `APIResponse` and `AsyncAPIResponse`. Calls that were receiving those two classes before the upgrade have nothing to switch, and those are the calls made through `.with_streaming_response`.